**My agent on Claude Managed Agents does a lot of web lookups. I figured search was bundled into the hourly session fee. Is it?**

Search isn't bundled. When web search is triggered inside a Claude Managed Agents session, it carries the standard charge of $10 USD per 1,000 searches, the same price as web search on the Claude API. That works out to one cent per search, so a session that runs 200 searches adds $2 USD in search fees.

Budget for that alongside the session's token charges and its runtime charge. These are Anthropic's rates; on Amazon Bedrock, AWS bills Claude Managed Agents usage and they don't apply.